**Building a request wrapper by hand**

A hospital network's platform engineer is wiring Claude Enterprise adoption numbers into a low-code workflow tool. The tool makes plain HTTP calls, so she sets each header herself. Her draft attaches only the key, and she has copied that setup into six separate workflow steps.

One more header belongs on all six. Every request to the Claude Enterprise Analytics API must send the `anthropic-version` header, set to one of Anthropic's available API versions. The rule covers engagement and adoption endpoints as well as cost and usage endpoints, and it includes follow-up requests for later pages of results.

The simplest arrangement is a shared connection setting that all the steps use. It holds both `anthropic-version` and the Analytics API key, which the organization's primary owner creates in claude.ai with the `read:analytics` scope.